**A fix that helps only the cases it was written from**

An analyzer studies failing transcripts, an edit is made, and those same cases now pass while the test split shows no gain. The improvement did not carry beyond the examples that inspired it, so `/claude-api hillclimb` backs the edit out of the Claude-powered app and approaches the problem another way in the following round. An edit that also lowers the train score is removed as well, before anything new is built on it. The first pattern, train up without test up, is called overfitting.